The Common Room plugin's manager-report skill identifies "my team" once per conversation in two steps. Claude first calls `commonroom_list_objects` with objectType `Me`, which returns the caller's `id` and `personas`. It then lists objectType `Persona` to find the teams the caller manages, using this filter:

```json
{"type":"and","clauses":[{"type":"stringFilter","field":"managedBy","params":{"op":"eq","value":"<Me.id>"}}]}
```

The ids that come back are passed as `filters.personaIds`, and sub-teams are included.